The sandbox chart, `kubernetes/chart`, is the second Helm chart to upgrade in a Kubernetes deployment of self-hosted Claude Managed Agents. Upgrading it restarts the dispatcher, the component that manages sandboxes. Wait until the server chart upgrade has succeeded, then run:

```bash
helm upgrade cma kubernetes/chart --namespace cma -f cma-values.yaml --wait
```

Repeat for every environment, using that environment's Helm release name, namespace, and sandbox values file. One case differs: on GKE 1.36.3-gke.1767000 or later with sandboxes on the `v1alpha1` API, follow the steps for your GKE version instead.